**Reading `400` and `503` from the Claude Tag API: `include_inherited` and `channel_only`**

This reference card covers four failures in the Claude Tag API (beta, Claude Enterprise organizations only). Three involve `include_inherited`, a query parameter accepted by every `GET` request that returns Slack channels or workspaces. The Java and PHP SDKs spell it `includeInherited`, and C# and Go use `IncludeInherited`.

The parameter selects what appears in `settings`. Its default, `false`, yields only what the channel or workspace itself stores, with `null` for the rest. With `true`, the response holds the values that apply once inheritance has been resolved, and `enabled` and `guest_policy` always have a value.

| Status | Cause | What to do |
| --- | --- | --- |
| `400` | The value of `include_inherited` isn't a boolean | Send `true` or `false` |
| `400` | The parameter accompanied a setup or an update | Remove it |
| `503` | The value is `true` and the API can't read a level | Send the same request again |
| `400` | The request sets `guest_policy` to `{"type": "channel_only"}` and the organization doesn't have that option | Use another policy value |

Setup and update responses always hold stored values. To see what applies after a write, follow it with a `GET` request that sets `include_inherited=true`.

For the last row, the guest policy is what Claude does while a Slack guest is in the channel. The unavailable value, **Channel only** in claude.ai, has Claude answer with only the Bundles attached to the channel itself. The two alternatives are `{"type": "allow"}` (**Full access**), under which Claude answers, and `{"type": "restrict"}` (**Restrict**), under which it doesn't.